Two shortcuts appear in the design document for a library cataloging assistant on Claude Platform on AWS. The team would like a single identity record for the entire app under Anthropic's safeguards program, and one university customer has offered to bring its own storage and key.

Both ideas correspond to Enterprise Frontier Safeguards (EFS) options, and on Claude Platform on AWS or Claude Models on Google Cloud (Anthropic managed) both need a conversation before anything is made. To use one user profile for the whole application, the company asks its Anthropic account team before it creates any user profiles. To set up a customer's own bucket and key, the company asks the account team for the steps before the customer creates anything. So the developers hold off on profiles, tell the university to create nothing yet, and take both questions to the account team.